An auction-listing writer on Claude Fable 5.1 needs an alert for lost reasoning, and its developer wants a known-bad example to see exactly what the API reports.

The third request of the `drop_block_probe.py` self-test provides one. It takes the `thinking` block minted in the first request and replays it after changing the first user message. Preserved thinking requires everything before a block to match what produced it, so the API should return exactly one entry in `input_transformations`:

```text
{"type": "thinking_dropped", ...}
reason: "prefix_binding_mismatch"
```

On the Claude API, the response also carries a diagnosis header naming the shape of the edit: `pattern=first_message_rewritten`.

This is the outcome of the bare self-test command; with `--mode error` appended, a 400 is expected instead. If no drop appears, the probe prints `NOT WIRED` and exits 1, meaning that the check isn't running for the request.